On Amazon Bedrock, Claude Managed Agents comes with its own endpoint, its own client and setup, and its own permission policy defaults. The features that are unsupported on `bedrock-mantle`, the endpoint that serves Claude's Messages API, say nothing about it. What is unavailable for agents is covered separately, in the description of what differs for Claude Managed Agents on Amazon Bedrock.